**After setting workspace rate limits, where did the group type go?**

A provisioning script that sets a workspace's rate limits through the Claude Admin API and reads the group type back must look one level deeper on API version `2026-10-21`. The value is no longer a top-level `group_type` field; it sits at `group.type`. Listing rate limits for an organization or a workspace returns the same new shape. Requests to those list endpoints stay as written, because the `group_type` query parameter did not change.